**Troubleshooting: surprises after restoring a self-hosted Claude Managed Agents database**

Restoring a backup returns the database of a self-hosted Claude Managed Agents deployment to an earlier state. The symptoms below follow from that, or from how the restore was prepared.

**An agent that was paused is no longer paused.**
Pauses applied after the backup are lifted by a restore, and pauses from risk detection are no exception. The preventive step is the procedure "Keep a pause through a database restore." Skip it only when you are sure that, since the backup, no agent was paused and no sandbox was force-stopped.

**A tool call happened twice.**
Turns that were unfinished run again after a restore, so repeated tool calls are possible.

**Workload authorization grants have lost their credentials.**
A restore can remove them. Deployments that use these grants should go through the rollback rules for grants before restoring.

**Recent files are gone.**
All client writes since the start of the backup are discarded. Sessions created since the backup keep their `/workspace` files only if you copy them. Files API outputs written after the backup don't survive, which is why they should be downloaded while the new release (the one you are leaving) still runs.

**On Docker Compose, model calls use unexpected credentials or an unexpected URL.**
Compose passes the terminal's Anthropic variables to the server, which uses them for model calls. Clear them in the terminal used for the restore:

```bash
unset ANTHROPIC_BASE_URL ANTHROPIC_API_KEY ANTHROPIC_AUTH_TOKEN
```

**On Docker Compose, idle cleanup is on again.**
A value left in the terminal can re-enable it. Before bringing the stack down for the restore, run:

```bash
unset CMA_SANDBOX_WORKSPACE_KEEP
```